**Are the amounts in Claude's cost report in dollars?**

*Our dashboard reads `amount` from the Claude API's Get Cost By Dimension endpoint and puts a dollar sign in front. The totals look about a hundred times too high. What's going on?*

The values are cents. In each row from `GET /v1/organizations/analytics/cost` (beta, header `anthropic-beta: analytics-usage-cost-2026-08-24`), the `cost` object reports money as strings in fractional cents (minor units), so divide by 100 to get dollars. An `amount` of `"1250.5"` means 1,250.5 cents, or $12.505.

Two amounts are provided. `amount` is post-discount and pre-credit, so discounts are applied but credits are not. `list_amount` is the list price before any discount. The `currency` field gives the currency code and is currently always `"USD"`.